Caching prompt content is possible in asynchronous batch work on the Claude API, and an optimization released on January 10, 2025 aimed to raise the cache hit rate for batches. Deletion is covered too, through a delete endpoint added on December 19, 2024. Both prompt caching support and the delete endpoint are part of the Message Batches API.